**Q: Say I open the support-desk example plan in single-agent-loop-kit cold, in a fresh session. How are the decisions written down, and how would I know where to carry on?**

Each agent in that plan, from anthropics/single-agent-loop-kit, gets one verdict: main, merge, fold, as-tool or keep. The verdict sits in a table row with a one-sentence reason, evidence drawn from code lines or traces, and a confidence level.

Progress is tracked in two status boxes, both ticked in the plan from the 2026-10-08 audit:

```
- [x] Verdicts agreed with the person (end of step 0)
- [x] Main eval agreed and baseline measured (end of step 1)
```

A new session starts at the first unticked status box. After that, it moves to the first unticked item in the plan's worklist of changes.